With the trade show over, the team behind a badge-printing kiosk wants to clear out its Claude setup and asks what `terraform destroy` will take with it, since a few scripts still hold keys.

Under the Anthropic Terraform provider, four of its resources are archived permanently. `anthropic_workspace` is archived along with its Developer API keys, and `anthropic_service_account` along with its service account keys, so the team should find out which scripts rely on those keys first. `anthropic_federation_issuer` and `anthropic_federation_rule` are archived for good as well. `anthropic_telemetry_destination`, the OpenTelemetry destination, is deleted.

The first attempt may not get that far. Some resources have deletion protection, which is on by default, and while it's on, `terraform destroy` stops with an error and does not perform the archive or delete. Turning it off is the point at which the permanent outcome becomes possible.